Before a holiday closure, Dmitri, who supports the phones at a veterinary clinic, wants to fetch the current settings for how calls are handled and then change them. He saw scopes ending in `call_handling_setting` and expected the read permission to use the same resource name.

It does not. In the granular scopes reference of the Zoom plugin for Claude (anthropics/knowledge-work-plugins), which maps Zoom API endpoints to OAuth scopes, "Get call handling settings" uses a list-style name: `phone:read:list_call_handling_settings`. The other three Zoom Phone Call Handling endpoints use the singular resource. Adding a setting uses `phone:write:call_handling_setting`, updating uses `phone:update:call_handling_setting`, and deleting uses `phone:delete:call_handling_setting`.

All four are listed only with `:admin` or `:master`. To read and then update with the `:admin` forms, Dmitri's pair is `phone:read:list_call_handling_settings:admin` and `phone:update:call_handling_setting:admin`.